Contributor is the entry role on the Model Context Protocol (MCP) Contributor Ladder. It describes anyone who has contributed to MCP in any form, whether through issues, pull requests, group discussion, documentation or help given to others. The role has no formal requirements and no minimum time. It also grants no special access, although issues and group meetings are open to all.